**Collecting a paragraph of text in a mod**

Camille writes a mod, an extension that hooks into Claude Code and draws its own interface elements, to gather release notes from teammates. Her text field holds a single line, so she has been asking people to separate their points with semicolons.

Claude Code 2.1.301, released October 15, 2026, added `rows` to a mod's `Input`. Giving the `Input` a `rows` value produces a text field of several lines in the terminal. The keys work as follows:

- Enter submits the text.
- Shift+Enter starts a new line.
- A backslash typed before Enter also starts a new line.

Camille adds `rows` to her `Input` and tells teammates about the two ways to break a line, since pressing Enter on its own sends what they have written so far.